**`completions.create`, `HUMAN_PROMPT` and `AI_PROMPT` on `anthropic` 1.x**

`completions.create`, `HUMAN_PROMPT` and `AI_PROMPT` are names from the 0.x line of the `anthropic` Python SDK, and code that uses any of them breaks on 1.x. Such code must be ported to the Messages API of the Claude API. The port is more than a mechanical edit, because each ported call needs a model chosen for it. That model choice belongs to the project owner, so state it explicitly when reporting on the upgrade.